**Q: What sets `rfq_issued_at` in Claude for Manufacturing?**

The buyer's own report of sending. The plugin's supplier-quote-request skill records a supplier email as sent only when the buyer says so, for example *"sent to Example Plating and Example Finishing this morning"*. The record keeps both the date the buyer gave and the buyer's words. The first such date becomes `rfq_issued_at`, and that value closes Chain 5's handoff segment. Showing a draft does not set it, because under this skill a draft only counts as sent after the buyer reports sending it.